**Q: My understanding is that Claude's ActiveCampaign connector only drafts emails and I still have to send them myself. Right?**

That is mistaken, going by the connector's listing in the Claude marketplace. The listing says you can "create, edit, and send email campaigns," so sending is included alongside writing and editing. Email is also only part of what it claims. The same listing says the ActiveCampaign connector lets you build automations, manage your sales pipeline, organize contacts, and add tags. The stated scope therefore runs from the campaign itself to the contact records and the pipeline in your ActiveCampaign account.